One possible cause of a `400` while deleting an end customer's user profile through the Claude API lies outside the profile: a workspace still has it attached. Clearing that error takes an irreversible step that ends all requests through the workspace and cuts off access to its files and batch results. The step is archiving, and it has to be done for each attached workspace before the user profile delete is accepted.